**Q: Timeline for Elation Health's switch to Claude?**

Three days to integrate, then roughly two weeks to roll out. Anthropic's customer story reports that a small Elation Health engineering group had Claude wired into internal builds in three days, using the company's existing chart-search and Clinical Insights infrastructure. Clinical Insights is the chart summary feature in Elation's primary care electronic health record. Elation then released the Claude-backed version to 100% of users over roughly two weeks without disrupting clinician workflows. During the work, the team simplified prompts in several places and removed workaround logic it had introduced for other model providers.